**Sending version and beta headers when listing telemetry destinations**

A request that lists an organization's telemetry destinations through the Claude API can carry a version string and a set of beta values, and neither one is required. The version travels as a plain string, for example `2026-10-21`, while the beta values form an array of the AnthropicBeta type. On the beta endpoint `GET /v1/organizations/telemetry_destinations`, the first goes in the `anthropic-version` header and the second in the `anthropic-beta` header.